In INC-2005, a fictional test-fixture thread from Anthropic's On-Call Kit, no alert fires and nobody is paged when the number of executed tests drops. Dan Kovac asks how the team missed it, and Priya Shah answers that nothing failed: "we alert on failures, not on absence." Her proposed remedy is to track the executed-test count, which she adds to the team's wishlist. The characters and events are invented for the anthropics/oncall-kit fixture corpus.